**When I give Claude a paper and its supplementary data to verify, should I say anything about my reasons, or just upload and go?**

Say why you're examining it. When you upload a paper with its supplementary data files in Claude.ai, describe your purpose along with the request to verify the statistics. A short statement is enough, such as "I'm considering citing this extensively" or "these results seem surprising and I want to understand them better." You could open like this:

```
I'm reading this paper that's central to my literature review, and I want
to understand it more deeply before citing it extensively. I've got the
published manuscript and their supplementary data files.
```

Then ask Claude to extract the statistical claims and rerun each analysis on the data.